A language-tutoring app's backend keeps the last signed log statement it verified. Its developer worries that a planned change of signing key will make that saved statement uncheckable.

In the Access Transparency transparency log (beta, Claude Platform Compliance API), these statements are checkpoints, and replacing a key is a rotation. A rotation works as a cutover: from some checkpoint onward, the new key signs new checkpoints in place of the key it replaces.

Planned rotations are arranged so that both sides of the cutover verify. The new key shows up in the `log_keys` array of `GET /v1/compliance/transparency_log/keys` before it signs anything. Earlier keys remain listed, so a checkpoint saved before the rotation keeps verifying. The backend handles this by selecting the key whose `key_hash` matches each signature line, instead of assuming a single fixed key.